The Vercel plugin for Claude Code has three key features, as its claude.com marketplace listing describes them. The first is production deployment with a single command. The second is live log streaming, turned on with the `--follow` flag and meant for debugging in real time. The third is a streamlined project setup that includes management of environment variables.